**Q: Our Go codebase still imports `github.com/anthropics/anthropic-sdk-go` without `/v2`. I figured I'd pull in the `/v2` Google Cloud package for one file and leave the rest alone. OK?**

That won't compile. Every import of the SDK must use a single module path, either bare or `/v2`, and mixing the two fails.

You can stay on the bare path and still use Claude Models on Google Cloud (Anthropic managed), the Anthropic-operated Claude API reached through a Google Cloud project. The bare module supports it in v1.83.0 or later:

```bash
go get github.com/anthropics/anthropic-sdk-go
```

```go
import "github.com/anthropics/anthropic-sdk-go/googlecloud"
```

Construct the beta client with `googlecloud.NewClient(ctx, googlecloud.ClientConfig{})`. Should you prefer `github.com/anthropics/anthropic-sdk-go/v2/googlecloud`, move all of the project's SDK imports to `/v2` together.